Bling MCP is a plugin in the Claude marketplace that lets users access and manage their Bling account directly in Claude. MCP stands for Model Context Protocol, and the plugin's listing describes Bling MCP as the official Model Context Protocol connector for Bling. The same listing calls Bling "Brazil's leading e-commerce platform." Its summary line reads: "Access and manage your Bling directly in Claude."